Resent input is the natural first target when a Claude API workload costs too much, because its price can be lowered without making any answer worse. An agent repeats its system prompt, tool definitions and earlier turns on every request, and that repeated text can be billed at a much lower rate. The lever that does this is prompt caching. It goes in before anything else is changed, and it is a lasting setting that stays on after the optimization work has ended.